Getting a report on the current diff with no files changed is something Claude Code supports out of the box. Each run follows one structured approach, because the review playbook is defined in a skill (a set of instructions that loads on invocation). The built-in skill that does this is called with the slash command `/code-review`.